Enrichr MCP Server is a Model Context Protocol (MCP) server, made by Tianqi Tang, that provides gene set enrichment analysis using the Enrichr API. Under the heading "Tools", its listing in the Claude marketplace gives two names. The first is `enrichr_analysis` and the second is `suggest_libraries`.